A smart home controller streams replies from Claude Sonnet 5.6 and acts on any tool call it finds in the finished message. One evening it tried to set a thermostat with the temperature missing.

The controller uses strict tool use (`strict: true`), the part of structured outputs on the Claude API that holds tool inputs to their schemas. The presence of a `tool_use` block isn't enough to act on, because a stream helper's final message can end with a `tool_use` block whose input is incomplete.

Run tools only when `stop_reason` is `tool_use`. On a stream, also wait for the `message_stop` event before running anything.

The count of calls deserves care as well. A successful response can hold fewer tool calls than Claude made, so the controller shouldn't assume that every call Claude made appears in the response.